**Questions and answers: CMEK in the Admin API**

*What is CMEK, and where is it configured?*
It stands for customer-managed encryption key. Anthropic's Admin API handles these keys as external keys, reached in the Python SDK at `client.beta.organization.external_keys`.

*How many steps does setup take?*
Three. Register the key, validate it, and attach it to a workspace:

```python
key = client.beta.organization.external_keys.create(
    display_name="prod-key", geo="us",
    provider_config={"type": "aws", "kms_arn": "arn:aws:kms:..."},
)
client.beta.organization.external_keys.validate(key.id)
client.beta.organization.workspaces.update("wrkspc_...", external_key_id=key.id)
```

*Which value links the steps together?*
The `id` on the object returned by `create`. It is passed to `validate` and then set as the workspace's `external_key_id`.

*What if the target workspace doesn't exist yet?*
Create it with `ws = client.beta.organization.workspaces.create(name="Production")` and use `ws.id` in place of `"wrkspc_..."` in the update call.

*Does the same code work on Claude Platform on AWS?*
No. That platform uses another client for CMEK setup and has no validation stage, so a script written for it should not include the `validate` call.

*Can this be done from a language other than Python?*
Yes. Admin API operations are shaped alike in every SDK (releases from August 26, 2026 on), with the accessor spelled in the language's own style. In TypeScript, for example, the sub-resource is `externalKeys` under `client.beta.organization`.